**Trace: one Activity Feed backfill, request by request**

A backfill reads the Compliance API Activity Feed (`GET /v1/compliance/activities`) from newer entries toward older ones. A and B below stand for `last_id` values, which act as cursors.

| Request | Outcome | Action |
| --- | --- | --- |
| No `after_id` (nothing stored yet) | `last_id` A, `has_more: true` | Store the page, then move to A |
| `after_id=A` | Timeout | Stay at A |
| `after_id=A` again | `last_id` B, `has_more: false` | Store the page, stop, persist B |

The first row omits `after_id` because no cursor was saved. A resumed run would begin at its stored cursor. In every row, storage comes before the move, and B is persisted only after all the pages that it covers are stored.

Row two shows the retry rule. A timeout, 5xx, or network error does not advance the position, and A came from a successful page, so it is still valid.

Each step reaches older entries because activities sort newest first. The cursor parameter picks the page direction and the sort order picks the time direction, so `after_id` on chats or chat messages, which sort oldest first, does not lead back in time.

Other endpoints need a different loop. Organizations, users, roles, role permissions, groups, group members, projects, and project attachments pass `next_page` back as `page`, stop on `has_more`, and sort in an endpoint-specific order. Files are fetched singly by ID.

Local session endpoints add a clock. Tokens for local session messages expire 24 hours after the first page of a walk (one pass through the pages), after which the walk restarts without `page`. Older tokens on the local session list are accepted but re-evaluated against the current retention boundary, which can skip sessions, so that walk should also finish within 24 hours.